"Stair-stepping" is defined in the sample Acme Insurance claims manual, a file in Anthropic's claude-cookbooks repository describing a made-up insurer, as "repeated small reserve increases to avoid authority triggers." Section 6.3, on reserve adequacy, prohibits the practice and says it is audited monthly. Under the same rule, the reserve on a claim must reflect probable ultimate exposure rather than the best case, and reserves are reviewed at 30/60/90 days and at any adverse development.